**Handling `async_tools_unsupported` in code**

*What should my error handler do when a Claude Managed Agents session create comes back as a 400 with `error.details.error_code: "async_tools_unsupported"`? I assumed it always means I picked the wrong model.*

The model is only one possible cause. The code means that a model doesn't support async tools (the setting that lets an agent work while calls run), or that they aren't offered to the caller, or that they aren't offered for the session's configuration.

The recovery is to create the session again without the `async_tools` field. In Python:

```python
session = client.beta.sessions.create(
    agent=AGENT_ID,
    environment_id=ENVIRONMENT_ID,
)
```

That session has async tools disabled, so let the user know that the agent will wait for its tool results.